**Is `workflows.enabled` something I put in `.env`?**

*Question:* I want `workflows.enabled` set to `false` for self-hosted Claude Managed Agents 0.20.0. We run one Docker Compose deployment and one on Kubernetes. I guessed `.env` for Compose. Where does it really go?

*Answer:* Server settings have one home per platform. On Docker Compose it's `compose.config.yaml`. On Kubernetes it's under `server.config` in the server values file, `cma-server-values.yaml`. While preparing an upgrade, edit the new release's copies, because the old release doesn't start with a setting that it doesn't support.

One exception to watch for in Anthropic's upgrade guide: an item marked Kubernetes names a chart value, and chart values belong outside `server.config`.